"Why can't I see what the soil-report helper is doing step by step?" asks a developer whose landscaping-quote app listens to one feed for the whole job. The feed shows the helper starting, then a permission request, then the helper finishing, with little in between.

The feed is behaving as designed. In Claude Managed Agents (beta, header `managed-agents-2026-04-01`), the session-level event stream at `/v1/sessions/{session_id}/events/stream` is the primary thread. It is a condensed view of activity across all threads. It leaves out the full activity of subagents, the helper agents that receive delegated work, but it does show the start and end of their work and blocking events such as tool permission requests.

This stream therefore suits the app's overview and its approval prompts. For the soil-report helper's details, the developer should look at that agent's own session thread.